# Code review: a scaffolded eval case for a changelog plugin

A pull request adds a case for `claude plugin eval`, the Claude Code command (v2.1.269 or later) that scores a plugin against test prompts. The case directory holds `prompt.md`, a Bash script named `fixture.sh`, and this `case.yaml`:

```yaml
schema_version: "1.1"
name: changelog-from-diff
tags: [smoke]
context:
  scaffold_script: fixture.sh
  add_dirs: [resources]
```

**`case.yaml`: approved.** Both required fields, `schema_version: "1.1"` and `name`, are present. Since each run's workspace starts empty, the `context` block is the right place to ask for a repository. Listing `resources` under `add_dirs` lets Claude read that fixture directory during the run.

**`fixture.sh` reads a variable exported in the author's shell.** That variable will be missing. A scaffold script receives your `PATH`, a `HOME` pointing at the run's temporary home directory, `TMPDIR`, and a few constants like `TERM=dumb`. Other shell variables stay out, and so do the case's `EVAL_*` variables. Please write the value into the script.

**`fixture.sh` writes project configuration.** Please remove it, because project configuration created by a scaffold script isn't loaded. Limit the script to files and git state.

**`fixture.sh` has a slow setup step.** A script that takes more than 120 seconds, or exits with a non-zero status, gives that run a score of 0 and a `scaffold failed` error. Trim the step.

**The suggested command omits `--scaffold`.** Without the flag the script never executes. Use:

```bash
claude plugin eval . --scaffold
```

The script executes with your own identity, outside the sandbox that the agent runs in. That is acceptable here because our organization wrote the suite. The flag should not be passed for suites written by anyone else.